Federal agencies were offered the whole Claude model family when Anthropic announced, on April 2, 2025, authorization for FedRAMP High (Federal Risk and Authorization Management Program) and Department of Defense Impact Level 2 workloads through Vertex AI on Google Cloud. The one model Anthropic singled out, describing it as its most intelligent as of that date, was Claude 3.7 Sonnet.